**How to deduplicate, upsert and look back with the `sql-queries` skill**

These steps draw on the `sql-queries` skill in Anthropic's data plugin, from the knowledge-work-plugins GitHub repository. The first uses one of the skill's common patterns, and the other two use its Delta Lake features for Databricks SQL.

**1. Keep one row per key.** The skill's deduplication pattern numbers the rows for each `entity_id`, newest first, inside a CTE (a named subquery introduced by `WITH`) called `ranked`. The final query keeps only the row numbered 1, which is the most recent record.

```sql
WITH ranked AS (
    SELECT
        *,
        ROW_NUMBER() OVER (
            PARTITION BY entity_id
            ORDER BY updated_at DESC
        ) as rn
    FROM source_table
)
SELECT * FROM ranked WHERE rn = 1;
```

`ROW_NUMBER()` is one of three ranking window functions that the skill lists, next to `RANK()` and `DENSE_RANK()`. Each takes an `OVER` clause, as in `RANK() OVER (PARTITION BY category ORDER BY revenue DESC)`.

**2. Upsert into a target table.** An upsert updates rows that match and inserts rows that do not. The skill writes it with `MERGE`, matching on `id`:

```sql
MERGE INTO target USING source
ON target.id = source.id
WHEN MATCHED THEN UPDATE SET *
WHEN NOT MATCHED THEN INSERT *
```

**3. Inspect earlier states.** Run `DESCRIBE HISTORY my_table` to see the table's history. Delta Lake time travel then queries the table as of a chosen point, named either by version number or by timestamp:

```sql
SELECT * FROM my_table VERSION AS OF 42
SELECT * FROM my_table TIMESTAMP AS OF '2024-01-15'
```